**When the ai-governance-legal interview asks about "shadow AI," what counts? Just people sneaking ChatGPT?**

That is one of three categories. After the formal tool inventory, the plugin's cold-start interview asks what AI is actually in use beyond the approved tools. The first category is AI embedded in tools you already approved, such as Slack AI summaries, Microsoft Copilot, Salesforce Einstein, Gmail smart compose and Zoom AI Companion. The interview notes that many organizations adopted these as "productivity tools" and never triaged them as AI.

The second is consumer AI that employees adopted without central approval, including ChatGPT, Gemini, Claude and Perplexity. The third is vendor AI you may not know about: a CRM tool with AI scoring, a document system with AI classification, or an HR platform with AI screening.